**Q: I've seen compliance tools that run off a built-in table of laws. Does reg-gap-analysis work from one of those?**

It is told not to. The reg-gap-analysis skill in the ai-governance-legal plugin (anthropics/claude-for-legal) says: "Build the gap analysis from the researched requirements, not from hardcoded reference tables." Before the gap analysis begins, Claude is to research the currently operative AI regulatory regimes for the jurisdictions in the user's footprint. For each regime it identifies six things:

1. Scope
2. Applicability thresholds
3. Risk-tier definitions
4. Substantive obligations
5. Enforcement mechanism
6. Effective dates

The comparison with the organization's current AI governance posture then rests on the requirements that this research turns up.